# Installing Claude Code on Windows: reading the first error

A failed Claude Code install on Windows often traces back to the shell in which the command was typed, and the error text tells you which correction to make.

**The command and the shell don't match.** `irm is not recognized` and `The token '&&' is not a valid statement separator` both call for switching to the install command meant for the shell you have open. Two other messages, `'bash' is not recognized as the name of a cmdlet` and `A parameter cannot be found that matches parameter name 'fsSL'`, are resolved by running the Windows installer command.

**No usable shell.** Claude Code on Windows needs one of two things: Git for Windows, which supplies bash, or PowerShell. When the error `Claude Code on Windows requires either Git for Windows (for bash) or PowerShell` appears, install one of them. `Claude Code does not support 32-bit Windows` has a smaller fix, which is to open Windows PowerShell and avoid its x86 entry.

**A web page arrived in place of the script.** In CMD this shows up as `< was unexpected at this time`. Other signs are `The term 'System.Xml.XmlDocument' is not recognized`, parse errors from `Invoke-Expression` or `iex` that quote HTML tags or CSS, and a `ParserError` with `ParseException`. Each means that the install script request returned HTML.

**The install starts but doesn't finish.** If script text scrolls past and nothing gets installed, run the complete install command. For `The process cannot access the file ... because it is being used by another process`, clear the downloads folder and retry. For `running scripts is disabled on this system` or `PSSecurityException`, allow the npm shims to run.